A tool call that unexpectedly fails with a method-not-found or invalid-parameters error suggests that an MCP client's cached data is out of date, and the client MAY fetch again right away even though the entry is still fresh. In the opposite case, the server is down or the network fails during a refresh, and the client MAY keep serving its stale copy. The 2026-07-28 Model Context Protocol specification permits both departures from the window set by `ttlMs`.